**Realistic context in Agent Skills test prompts**

Realistic context means the details that real users put in their messages: file paths, column names and personal context. Test prompts for Agent Skills evals, the structured evaluations of a skill's output, should contain such details. A prompt like "I have a CSV of monthly sales data in data/sales_2025.csv. Can you find the top 3 months by revenue and make a bar chart?" qualifies. One like "process this data" is too vague to test anything useful.